**Inputs go up, generated files come down: the Claude Files API in Python**

Anthropic's Python SDK gathers the Files API under `client.files`, which needs SDK 0.124.0 or later and no beta header, since the API is out of beta. It is not offered on Amazon Bedrock or Google Vertex AI. Five methods cover the work:

| Method | Purpose | Argument |
|---|---|---|
| `upload` | store a file | `file=` |
| `list` | enumerate stored files | none needed |
| `retrieve_metadata` | describe one file | file ID string |
| `delete` | remove one file | file ID string |
| `download` | fetch one file's contents | file ID string |

A file ID is a string such as `"file_011CNha8iCJcU1wXNR6q4V8w"`.

Although `upload` and `download` look like a matched pair, they are not inverses. A file qualifies for `download` only if the code execution tool or skills created it. Anything that the developer sent with `upload` stays available for use in Messages API requests but cannot be fetched back, so an application that will need the original again keeps its own copy.

For a file that does qualify, the `download` call returns an object, and a second call decides where the contents go. This pair of lines puts them on disk:

```python
file_content = client.files.download("file_011CNha8iCJcU1wXNR6q4V8w")
file_content.write_to_file("output.txt")
```

A program that only wants to process the contents can skip the disk. The same object offers `read()`, which returns bytes, and `text()`, which returns text:

```python
raw = client.files.download("file_011CNha8iCJcU1wXNR6q4V8w").read()
body = client.files.download("file_011CNha8iCJcU1wXNR6q4V8w").text()
```

Both `read` and `text` are methods, and the parentheses are part of the usage.